An in-house lawyer at a furniture maker has finished negotiating a supply agreement and wants help with the last stretch: getting it checked and out to the people who will sign it. The signature-request skill covers that stage. It belongs to the Legal Productivity Plugin in Anthropic's GitHub repository anthropics/knowledge-work-plugins, a plugin for in-house legal teams that is primarily designed for Cowork, Anthropic's agentic desktop application, and also works in Claude Code.

The skill prepares and routes a document for e-signature. It does three things with the supply agreement: it runs a pre-signature checklist to verify that the document is complete, it configures the order in which people sign, and it sends the document for execution. The skill assists with legal workflows but does not provide legal advice, so the lawyer still verifies that the agreement is in final form before sending.